**Refresh tokens and Claude Managed Agents workload authorization grants**

A refresh token has no place in the response to a workload authorization grant. These grants, in beta and available by request, are short-lived JWTs that Anthropic sends to an OAuth token endpoint so that a Claude Managed Agents agent can obtain an MCP server access token under its own identity. Return the bearer access token and don't issue a refresh token with it. When the access token needs renewal, Anthropic signs a new grant.